Three months after staff started writing up ideas with Claude, a delivery manager is asked whether the change worked. Anthropic's AI-native SDLC playbook supplies measures for its `intent.md` play, in which ideas are committed as markdown proto-specs. The leading indicator is the time from first conversation to a committed `intent.md`, read from the git history of the shared intent home, which records author and time stamp. The playbook expects this to fall from a multi-week elicitation and refinement cycle to hours. There are two lagging indicators. One is the survival rate, the share of `intent.md` files that the product owner accepts into Stage 2: Design rather than closes. The other counts changes made to an `intent.md` after the first `spec.md` commit, the requirements and design spec, for the same change.